Turning a feature on one time and having it cover each of a company's linked Claude organizations is how some features work, the Compliance API among them. Take a company with a Claude Enterprise organization and a Claude Console organization linked together: enabling the Compliance API once reaches both. The switch is made on the organization that holds them, the parent organization, and single sign-on for all the linked organizations is set up there too.